**Where to look when the Claude add-in isn't active**

If Claude doesn't see an open file during a task that spans Microsoft 365 apps, the add-in may not be active in that app. A Windows user finds it under Home, Add-ins, while a Mac user reaches it through Tools, Add-ins. Those two paths are how the Claude for M365 add-ins get activated in an app such as Excel or PowerPoint. Working across apps must also be switched on in the add-in settings for the file to be seen.